**Designs and slide decks in a Claude Desktop on 3P export**

A Claude Desktop on third-party (3P) export, the zip file used to move to a new device, carries designs and slide decks when both devices run version 18.19841.0 or later. Comments on them don't move. The items are imported only if the administrator has turned on Design and Slides, and the user finds them under **Artifacts**. To send a comment to Claude from an imported design's or deck's own page, the user first continues the imported chat or task that made it.